Data retention in Claude Enterprise sets how long data is kept. The retention period itself can be changed whenever the admin likes. The catch is deletion: conversations already deleted under a shorter window are gone for good. For that reason data retention is listed among the four hard-to-undo rollout settings, even though the setting can be adjusted at any time. It falls under the Visibility decision.